**Claude Code refused to edit my Windows-1252 file. Couldn't it just delete the file and write it again?**

It can, but you would lose the encoding. When the Edit, Write, or NotebookEdit tool refuses a non-UTF-8 file, Claude is still able to delete it and create it again with Write. The new file is UTF-8, so the original Windows-1252 encoding is gone.

The error message from the refusal points Claude to two other routes: make the change with a shell command that keeps the file's encoding, or ask you about converting the file to UTF-8 first. If the file has to stay in Windows-1252, the shell command is the route that keeps it.